**Naming the workspace when creating a vault credential through AWS**

The URL for creating a Managed Agents vault credential (beta) on Claude Platform on AWS contains a region and a vault ID, but no workspace. In the sample curl request, the workspace ID travels in an HTTP header instead, with its value read from the variable `$ANTHROPIC_AWS_WORKSPACE_ID`. The line to add to the POST to `/v1/vaults/$VAULT_ID/credentials` is `-H "anthropic-workspace-id: $ANTHROPIC_AWS_WORKSPACE_ID"`, and the header it sets is `anthropic-workspace-id`.